**Using Claude in Outlook when staff have no Claude accounts**

An IT administrator at a logistics firm already sends the company's model traffic through Amazon Bedrock. The operations staff want help with their inboxes, but none of them has a Claude account.

Claude for Outlook, the add-in that brings Claude into an Outlook inbox and calendar, works in this setup without Claude accounts. That holds when an organization routes API traffic through an internal LLM gateway, Amazon Bedrock, Google Cloud Vertex AI, or Microsoft Foundry. It is the same gateway pattern that Claude Code uses, and the add-in is generally available this way.

The administrator should check the models first. Through these platforms, Claude for Outlook supports Claude Opus 4.7 and later and Claude Sonnet 5 and later. Earlier generations are not available in Outlook there. Setup steps and gateway requirements are in the guide "Use Claude for M365 with third-party platforms".